**GET `/v1/compliance/apps/sessions/remote`**

```
GET /v1/compliance/apps/sessions/remote
```

This endpoint of Anthropic's Compliance API, titled "List remote sessions", returns a list of remote sessions. A remote session is a Cowork session that runs in an Anthropic-managed cloud environment. The scope of the listing follows the key used for the request: it covers sessions across the organizations that the key may read. Each session in the list is described by metadata, without transcript content.